On the Claude API, a prototype for a brewery's batch-tracking agent was built with Managed Agents, and it reasoned after every fermentation reading before choosing its next tool. Production has to run on Claude Models on Google Cloud (Google managed), so the developer checks what carries over.

The reasoning between tool calls is interleaved thinking. On the Claude API it is listed for both the Messages API and Managed Agents, and in Managed Agents it is always on. On Claude Models on Google Cloud (Google managed), only the Messages API is listed for the feature. Microsoft Foundry is the same, whether hosted on Anthropic or hosted on Azure: Managed Agents has no interleaved thinking entry there.

The developer should plan the production version around the Messages API, where interleaved thinking is on by default as part of adaptive thinking for models with Available status.